To stop weekend stalls, a newsletter developer wrote a loop that says yes whenever the agent asks permission. The stalls ended, and so did the oversight.

In Claude Managed Agents (beta), a tool call can be paused for approval under the `always_ask` or `auto` permission policy, and a paused session waits indefinitely. An unattended session therefore needs a client that answers paused calls or interrupts the session. A client that allows every call without showing it to a person is the same as `always_allow`, the policy that runs calls without approval.

The developer should replace the loop with one that shows each paused call to an on-call editor before allowing it, and interrupts the session when nobody is available. Sessions with async tools behave differently while waiting: a call held for approval doesn't stop the agent's other work.